**When `tool.check` fires**

`tool.check`, the Claude Code mod event where the decision to let a tool call run is made, has a fixed place in the sequence. It fires once the `PreToolUse` hooks have run. It comes before the permission prompt, before auto mode's classifier, and before any `PermissionRequest` hook. A mod's hook on this event therefore acts ahead of the point where the user is asked.